Sometimes a Cowork project goes unused past the organization's deletion period and keeps its chats and tasks anyway. In Claude Desktop with the organization's own model provider, two things can explain it. One is a reminder that hasn't come yet in any of its tasks or threads. The other is an enabled scheduled task, provided the organization allows scheduled tasks. That task's earlier runs still disappear individually by age, except when the project coordinator is switched on and able to run on your machine.